# Questions a network engineer asks before approving a self-hosted sandbox

Claude Managed Agents can run an agent's tools in a container that you operate. This mode is an environment whose `config.type` is `"self_hosted"`, and a process of yours called the worker connects it to Anthropic.

**Do we need to accept inbound connections from Anthropic?**
No. Every connection starts on your side. The worker long-polls Anthropic's work queue, and Anthropic never dials into your network.

**Which parts run on our machines?**
Tool execution does: bash, file operations and code all run inside your container. The agent loop remains on Anthropic's orchestration layer.

**Does anything about a tool call reach Anthropic?**
Yes. The inputs and outputs of tools travel to Anthropic's control plane, because the model has to see results. Filesystem contents and the sandbox's network egress stay within your environment, but whatever a tool returns as output does not.

**Will web searches go out through our container?**
They will not. `web_search` and `web_fetch` are the exception to local execution, since they run on Anthropic's servers in both self-hosted and cloud environments. The controls for them are in the agent toolset, where you can switch them off or limit them with `allowed_domains` / `blocked_domains`.

**What arrives in the sandbox from Anthropic's side?**
The agent's skills and the contents of any attached memory stores. Anthropic stores both and they are copied into your sandbox for the session. Changes made to memory sync back to Anthropic.